**Q: Claude Code hook `matcher`: regex or plain string?**

Either one. The `matcher` field filters when a hook fires, and Claude Code picks the evaluation from the characters in the value:

- `"*"`, `""`, or no matcher at all matches everything, so the hook fires on every occurrence of the event.
- A value made only of letters, digits, `_`, `-`, spaces, `,`, and `|` is an exact string, or a list of exact strings separated by `|` or `,` with optional surrounding whitespace.
- A value with any other character is an unanchored JavaScript regular expression.

So `Edit|Write` is an exact list, while `^Notebook` is a regex. The `FileChanged` and `StopFailure` events are the exception: their exact-match set is only letters, digits, `_`, and `|`.